**Carrying review findings from a Claude conversation into Excel**

After Claude has reviewed a reserve workbook in a conversation, the findings have to be handed to Excel by the user. The method is to request a one-paragraph brief that lists the formula flags with their sheet references, such as Triangles!K47 or Roll-forward!E22, then open the workbook and paste the brief into the sidebar. The pasting step is necessary because the Claude for Excel add-in starts a new conversation, apart from the one where the review took place.